**Building a "past conversations" screen**

An app that wants to show or remove earlier Claude chats can't query the Messages API for the conversations that it held between turns, because no list, read or delete operation exists for them. The screen has to draw on the app's own saved messages. Thread endpoints that a developer may have seen in Managed Agents don't apply, since those serve session threads within a Managed Agents session. The Messages API feature in question is the message thread (beta), unrelated to session threads despite the shared word.